**What sits under the title of the morning report**

*"Fairview: morning report, 31 Aug"* is the model title: site and production day, nothing else. A safety implication goes before anything further, so lockout lines lead, followed by a safety-flagged diagnosis record if one exists and by "Blocked — safety status unknown" for diagnosis records kept out of the rankings. Straight after comes the mandatory freshness banner, which cannot be demoted to a footnote. The banner reports which shifts the day really contains; a short-shift day is declared as such and does not count as a complete plant day. This ordering comes from the Claude for Manufacturing skill `daily-production-report`.